**Decision Guide: Pay, Reports or Leave in the Remote.com Plugin**

The Remote.com plugin, listed in the Claude marketplace on claude.com, reaches Remote's tools for HR, payroll, contractors, time off and expenses from inside Claude Code by way of the Remote MCP server. Three of its skills deal with everyday requests about pay, reports and leave. The subject of the request indicates which one fits.

**Is the request about viewing pay?** Choose `remote-payroll-and-payslips`. It shows payslips, salary history and payroll breakdowns in Remote, and it serves employees as well as employers. Words that point to it include pay stubs, paychecks, salary, net pay, deductions and payroll period.

**Is the request about producing or exporting a report?** Choose `remote-reporting`, which creates and downloads reports via tools for employers. Questions about the reporting library, the report builder, payroll reports, exporting report data, or downloads in CSV, XLS or XLSX format belong here.

**Is the request about time away from work?** Choose `remote-time-off-workflow`. With it, time-off requests can be submitted, approved, declined or cancelled, leave balances can be checked, and public holidays can be managed in Remote. Mentions of PTO (paid time off), vacation, sick days, leave or days off are its cues.

Payroll turns up under two of these skills. An employee asking about the deductions on a payslip matches `remote-payroll-and-payslips`, whereas an employer asking for a payroll report as an XLSX download matches `remote-reporting`.